A museum's digital coordinator tests a visitor question bot by comparing its replies with approved answers, character for character. Nearly everything fails, even replies that are right but longer or phrased differently.

Using a Claude model as a judge fits better, as recorded in the Claude Cookbook guide "Retrieval augmented generation" (July 2, 2024). There, Claude 3.5 Sonnet compared each Generated Answer with a reference Correct Answer and graded on substance instead of exact wording. It marked answers correct despite extra detail, different formatting, small wording changes or a missing minor detail. One answer said "Claude Console" or "Developer Console" where the other used the alternative name, and it passed. The judge's condition was that the answer neither contradicted the Correct Answer nor omitted critical information. The coordinator can keep her approved answers as references and have a judge apply those two tests.